Tunde is working through the Claude Academy course "Claude with Google Cloud's Vertex AI" in the evenings after his job as a QA tester. His Python notebook has a dozen cells that call Claude, and he has been typing the long model name by hand in each one.

The course avoids this by storing the name once in a variable. The model it uses on Vertex AI has the ID `claude-haiku-4-5@20251001`:

```python
from anthropic import AnthropicVertex

client = AnthropicVertex(region="global", project_id="your-project-id")
model = "claude-haiku-4-5@20251001"
```

Each call to `client.messages.create` in the Anthropic Python SDK can then pass `model=model`. Tunde replaces `"your-project-id"` with his Google Cloud project ID and leaves the model as it is for the whole course, since newer models reject settings that later lessons teach, including temperature and prefilled assistant messages.